Locking most manual Claude Tag edits in a Claude Enterprise organization that uses the beta Claude Tag API is a job for an organization owner. The owner opens Claude Tag's **Slack** page in claude.ai and selects the **Advanced** tab; the direct address is https://claude.ai/admin-settings/claude-tag/channels/slack?scopeTab=advanced. The setting to turn on there is labeled **API / Terraform read-only mode**, and it enables Claude Tag read-only mode.